**We allow a lot of partner organizations on Claude, and our proxy won't accept a header value that long. Do we have to cut the list down?**

Probably not. Tenant Restrictions (the network-level access control for Claude Enterprise plans and Console organizations) let you split the allowlist across numbered continuation headers. Append `;n=K` to the base header's value, where K is the total number of header lines, and put the remaining UUIDs in `anthropic-allowed-org-ids1` through `anthropic-allowed-org-ids{K-1}`:

```
anthropic-allowed-org-ids: <org-uuid>,<org-uuid>,...;n=K
anthropic-allowed-org-ids1: <org-uuid>,<org-uuid>,...
...
anthropic-allowed-org-ids{K-1}: <org-uuid>,<org-uuid>,...
```

Two limits apply: at most 10 header lines (K ≤ 10), and at most 500 organization UUIDs in total across all lines. Trimming is only needed if your list can't fit within those limits. The proxy must send every line you declare.